**Comparing the four classifications of privacy use-case-triage**

The use-case-triage skill belongs to the privacy-legal plugin in Anthropic's anthropics/claude-for-legal repository on GitHub. Each run ends by placing a data processing activity in one of four classes. In the table, PIA stands for privacy impact assessment and DPIA for data protection impact assessment.

| Classification | What it means | What follows |
|---|---|---|
| PROCEED | No PIA is needed. | Standard safeguards apply. |
| PIA REQUIRED | An assessment is needed. | It happens before or alongside deployment. |
| DPIA MANDATORY | A legal regime mandates a DPIA. | The bar is harder, and involvement of the data protection officer (DPO) or general counsel (GC) is likely. |
| STOP | The activity conflicts with the privacy policy or has no lawful basis as described. | It needs redesign before proceeding. |

The two middle classes both call for an assessment, but only DPIA MANDATORY rests on a regime's mandate. For that class the skill instructs Claude to research the trigger under the applicable regime and to cite primary sources.

STOP differs from both middle classes in kind. It does not ask for an assessment before deployment; it says that the activity, in the form it was described, has to be redesigned. PROCEED sits at the other end, although it removes only the need for a PIA and leaves the standard safeguards in place.

Whichever class applies, the skill's output also contains the reasoning, cross-plugin handoffs and, if required, a conditions table.